A `custom` entry in an agent's `tools` is the first of two steps for serving a custom tool (one your own code runs) from a self-hosted sandbox worker in Claude Managed Agents (beta). The entry declares the tool on the agent. Step two registers the implementation with the worker. The entry's `name` has to match the registered tool, so a declaration named `get_order_status` needs a worker tool called `get_order_status`.